**`inference_data_privacy` on Create Workspace, by SDK**

`inference_data_privacy` is accepted by the Admin API's Create Workspace request with the same contents used to attach an Enterprise Frontier Safeguards (EFS, beta) Google Cloud Storage bucket to an existing workspace. The Java and PHP SDKs spell it `inferenceDataPrivacy`, while C# and Go use `InferenceDataPrivacy`. If the request returns `workspace_created_incomplete`, the workspace exists already and you must not send the request again. In Python, the settings look like this:

```python
inference_data_privacy = {
    "safeguards_storage": {
        "type": "external",
        "external_storage_id": "estrg_01SDCCSbTxrXDpWc1phhtcfK",
    },
    "human_review": {"type": "disabled"},
}
```